**Forum thread: do I have to orchestrate every tool call myself?**

*My plan was a loop that tells the agent "now run grep, now open this file." Is that how Claude Managed Agents expects to be driven?*

That loop isn't needed for the built-in tools. In Claude Managed Agents (beta, header `managed-agents-2026-04-01`), the work is split in two. You decide which tools are available by listing them in the agent configuration. Claude then uses the built-in tools autonomously within a session, choosing its own calls as the task unfolds.

So your control point is the agent definition. Putting `agent_toolset_20260401` in the agent's `tools` list supplies the built-in tools, and its `configs` array lets you disable individual ones or attach a `permission_policy`, for example to require confirmation before a tool's calls run.